**Named sessions in Claude Code 2.0.64**

Named sessions came to Claude Code in version 2.0.64. The `/rename` command gives a session its name. Inside the REPL, Claude Code's interactive prompt, `/resume <name>` resumes that session, and from the terminal the equivalent is:

```bash
claude --resume <name>
```

Version 2.0.64 also added support for the `.claude/rules/` directory, which is documented at https://code.claude.com/docs/en/memory.